`tool_uses` is one of two units that the `trigger` option of `clear_tool_uses_20250919` accepts, and `input_tokens` is the other. `clear_tool_uses_20250919` is tool result clearing, part of the context editing beta on the Claude API (header `context-management-2025-06-27`), and `trigger` sets the threshold above which clearing starts. The unit determines whether activation follows prompt size or the number of tool uses. Either of these Python edits is valid:

```python
{"type": "clear_tool_uses_20250919", "trigger": {"type": "input_tokens", "value": 30000}}
{"type": "clear_tool_uses_20250919", "trigger": {"type": "tool_uses", "value": 20}}
```